**Step 1 of Claude Enterprise role-based permissions: the settings audit**

The audit of current settings is the first step in setting up role-based permissions on a Claude Enterprise plan. The admin reviews which features are enabled or disabled at the organization level in Organization settings > Capabilities. Next, the admin goes to Organization settings > Members to export or review the member list, and notes each member's current built-in role, which is User, Admin, or Owner.